**Q: Does Claude Code's codebase search helper always dig equally deep? It seems wasteful to do a full sweep just to find where one function is defined.**

It doesn't use one fixed depth. The helper is Explore, Claude Code's built-in subagent for file discovery and code search, and Claude specifies a thoroughness level when it invokes it. There are three:

- **quick** is for targeted lookups.
- **medium** is for balanced exploration.
- **very thorough** is for comprehensive analysis.

Finding where a single function is defined is a targeted lookup, the kind of job that the quick level is meant for. At any level, Explore works in its own context, so the search results stay out of your main conversation.